Succession is the process in SEP-2148 (MCP Contributor Ladder, created 2026-01-15) for replacing a Model Context Protocol Lead Maintainer who leaves the role for any reason. It starts with the departing person's written notice. If that person cannot give notice, it starts once the remaining Lead Maintainer(s) or the Core Maintainers determine that the person is unable to continue serving. Provided at least one Lead Maintainer remains, those remaining appoint the successor, using a majority vote if there are several, and they continue to govern until the appointment is made.